The founder of a real-estate research tool sees more runtime billed than expected. The agent spent most of the hour waiting for a data-crunching script, and she assumed that waiting was free.

For a Claude Managed Agents session with async tools, which let the agent carry on while calls run, runtime accrues whenever the session is `running`. That includes stretches when the agent does nothing except wait for a script or for a call that the server runs. Runtime can also accrue while the server has paused scripts because the agent has a lot of unread output.

Waiting on the client is different. A call that waits on her, such as an approval or a custom tool result, accrues no runtime once nothing else runs and the session is idle. An approval left pending alongside a working script is still billed time, because the session remains `running`.